**Short-term and long-term Amazon Bedrock API keys for Claude Code**

An Amazon Bedrock API key, the bearer token that Claude Code reads from `AWS_BEARER_TOKEN_BEDROCK`, comes in two types issued by AWS. Short-term keys last up to 12 hours, and AWS prefers them over long-term keys for production environments. Long-term keys remain valid until an expiration date that you set, and AWS recommends them only for exploration.